# Troubleshooting: Claude ignores a comment (Claude Code GitHub Action)

**Symptom.** Someone mentions Claude in an issue or pull request comment, and the Claude Code GitHub Action (`anthropics/claude-code-action`) gives no response.

**Background.** The action's inputs are `with:` keys in the `anthropics/claude-code-action` step. The optional `prompt` input carries instructions as plain text or as a skill invocation. When `prompt` is left out, Claude responds to the trigger phrase instead. The `trigger_phrase` input sets that phrase, and its default is `@claude`. A separate optional input, `claude_args`, passes CLI arguments to Claude Code.

**Checks.**

1. **Read the comment text.** It has to contain `@claude` as a complete word. Neither `/claude` nor `@claude-bot` counts. If the workflow sets `trigger_phrase`, look for that phrase instead.
2. **Check the commenter.** The user needs write access to the repository. Some exceptions apply to who can trigger runs.
3. **Check the app.** The Claude GitHub App must be installed on this repository.
4. **Check that workflows are enabled** for the repository.
5. **Check the secrets.** The API key or OAuth token has to be set in the repository secrets.

A minimal step that answers the default phrase looks like this:

```yaml
- uses: anthropics/claude-code-action@v1
  with:
    anthropic_api_key: ${{ secrets.ANTHROPIC_API_KEY }}
```

**If you see an authentication error.** A secret can exist and still hold a bad credential. Test the API key or OAuth token locally with `claude` to confirm that it is valid, and do that before you start debugging the workflow.